Matillion is a large software company based in Europe. Its product is a data integration platform that helps data teams build and manage pipelines for AI and analytics. According to Anthropic's Matillion case study, thousands of enterprises use the platform for insights, operational analytics and machine learning applications, and the customers named there include Cisco, London Stock Exchange Group and Slack.